The migration runbook for a code review bot reads: switch workspace, refresh all tokens immediately, archive the old workspace. The bot's customers pay for Claude usage through their own Claude organizations with Linked billing, which is in beta on the Claude API.

The runbook has two hazards, both involving the OAuth app's default workspace, where requests with customers' own access tokens run.

First, the switch takes a few minutes to reach `auth.claude.com`. A refresh during that wait can return tokens that still run in the earlier workspace, so the refresh should follow the wait.

Second, archiving a workspace revokes its customers' OAuth tokens and can't be undone. It belongs at the very end: after the wait, after refreshing every customer who has a refresh token, and after each customer without one has approved again with the same scope. Archive it only if it's no longer needed.